`chat_cowork_unified_metrics.chat` receives all of a user's project activity for a day when two things hold in the Claude Enterprise Analytics API: user activity is filtered by project, and the user sent a chat message that day in Chat and Cowork unified (claude.ai chat with Cowork's features). On days with no such message, the activity is counted in `chat_metrics`. Each day's project activity is counted in one of the two places only. The filter takes classic project IDs only.